Dmitri maintains the backend of a ticketing app and prefers to do everything from his terminal. His team's notification project has accumulated many message templates and delivery flows, and he wants guidance on handling them with commands.

The `knock-cli` skill, part of the Knock plugin in the Claude plugin marketplace, addresses this. It gives guidelines for working with the Knock CLI, Knock's command-line tool, to manage workflows, templates and other notification resources in a Knock project. It fits Dmitri's situation because his project already holds those resources and his question is how to manage them through the CLI. The skill is one of seven in the plugin, which the listing describes as "Skills and MCP tools for building notifications with Knock." Dmitri gets `knock-cli` by adding the Knock plugin through the "Add to Claude" link on its marketplace listing.